**When Claude Code relies on the gateway sign-in and nothing else**

An administrator can have Claude Code sessions authenticate solely with the organization's gateway sign-in. This applies to sessions launched from a terminal or IDE where the user hasn't picked a cloud provider via a variable like `CLAUDE_CODE_USE_VERTEX` or `CLAUDE_CODE_USE_BEDROCK`. The administrator's part lives in the machine's managed settings: either set `forceLoginGatewayUrl` or give `forceLoginMethod` the value `"gateway"`. The minimum version is v2.1.261, rising to v2.1.265 where `forceLoginGatewayUrl` is the only one of the two set.